A parallelization workflow works well when a complex task can be broken down into independent sub-problems. The pattern runs specialized requests to Claude simultaneously and aggregates their results at the end. Good candidates are situations where Claude is being asked to consider multiple options, to perform several types of analysis, or to handle different aspects of the same problem simultaneously.